**Get project details (Claude Compliance API)**

"Get project details" is an endpoint of the Claude Compliance API. It uses the GET method at `/v1/compliance/apps/projects/{project_id}` and returns detailed information for one specific project, the one whose ID appears in the path. The response is a single JSON object that includes the project's name, description, instructions, creator, tags, timestamps, and counts of attachments and conversations.

```
GET /v1/compliance/apps/projects/{project_id}
```